What you handed to a Claude Enterprise MCP tunnel at deployment decides how its certificate authority (CA) gets replaced. If you gave no certificate, setup made the CA: Helm values lack both `caSecret` and `serverCertSecret`, or the Docker Compose `setup` service uses `--register-ca`, and you replace the setup-created CA. Having supplied a CA plus its key shows up as `caSecret` on Helm or `--ca-dir` on Compose, and you replace your own CA. A supplied server certificate appears as `serverCertSecret`, has no Compose option, and calls for replacing that certificate's CA.